Marcus develops a language-learning app and is writing a thin wrapper around the Claude Platform records for the people who use it. He needs the exact verb, path and return type for adding, reading, changing, listing and removing a record.

The Anthropic TypeScript SDK provides these as user profiles, available in beta at `client.beta.userProfiles`. Three methods return a `BetaUserProfile`: `create({ ...params })` sends POST /v1/user_profiles, `retrieve(userProfileID, { ...params })` sends GET /v1/user_profiles/{user_profile_id}, and `update(userProfileID, { ...params })` sends POST to that same path. `list({ ...params })` sends GET /v1/user_profiles and returns `BetaUserProfilesPageCursor`. `delete(userProfileID, { ...params })` sends DELETE /v1/user_profiles/{user_profile_id} and returns `BetaDeletedUserProfile`.

```ts
const profile = await client.beta.userProfiles.create({ ...createParams });
const changed = await client.beta.userProfiles.update(userProfileID, { ...updateParams });
```